The growth-pulse skill in Anthropic's Small Business plugin comes with four reference files. `reference/data_sources.md` maps connectors to metrics and includes fallbacks. `reference/thresholds.md` holds the status cutoffs for each of the five views (channel trend, funnel conversion, campaign return, product performance and customer sentiment). `reference/output_template.md` gives the exact output structure. `reference/gotchas.md` covers the failure modes that produce confidently wrong growth advice.